**`incomplete: true` in a stream with server-side fallback**

`incomplete: true` marks a streamed block that closed unfinished. When a Claude API request uses server-side fallback and enables Resumable Messages (beta header `resumption-2026-10-08`), leave out any block that closes this way. The `fallback` block then takes that block's `index`. In the response's `content`, the complete blocks from the model that refused remain. An incomplete block does not remain, so remove it from the display.